**Reopening an old chat and asking a follow-up**

A user of the research analyst in the Chat SDK × Claude Managed Agents quickstart can open a past conversation and continue it, and the analyst remembers what it already researched, because the session keeps all research context on the server side. The bubbles are rebuilt from `user.message` and `agent.message` events returned by `sessions.events.list()`, with the code in `src/sessions.ts`. The sidebar's list of chats comes from `sessions.list({ agent_id })`, a server-side filter that omits archived sessions by default. Calls like these make the Managed Agents API the whole conversation store for this anthropics/claude-quickstarts project.